`fto-triage`, the freedom-to-operate skill in the ip-legal plugin of Anthropic's claude-for-legal repository, names three situations it is meant for. The first is when a product, process or feature is being evaluated for blocking patents. The second is when someone asks whether anything stops a launch. The third is building a claim-chart first pass against the most plausible patents before patent counsel reviews the matter. In each case the result is a triage and not a freedom-to-operate opinion.